**Getting a Zoom Server-to-Server OAuth token from three environment variables**

Three environment variables feed the Zoom plugin's example request for a Server-to-Server OAuth token. `ZOOM_CLIENT_ID` and `ZOOM_CLIENT_SECRET` are joined with a colon, base64-encoded and sent as Basic authorization, and `ZOOM_ACCOUNT_ID` fills the `account_id` query parameter. The POST has a null body:

```
POST https://zoom.us/oauth/token?grant_type=account_credentials&account_id=<ZOOM_ACCOUNT_ID>
Authorization: Basic <base64 of ZOOM_CLIENT_ID:ZOOM_CLIENT_SECRET>
```

Zoom's response holds the token in its `access_token` field. The helper doing this work is `getAccessToken`, part of the user-and-meeting example in the Zoom plugin from Anthropic's knowledge-work-plugins repository.